**`ambience` in a Claude Code mod's theme sound**

`ambience` is the background part of the `sound` object that a Claude Code mod passes to `$.theme.set`. Once the user has turned theme sound on, the Claude Desktop app plays it while the session's window has focus. After 10 minutes with no input it pauses, and the next input resumes it. The app decides when every theme sound plays, and a mod has no way to trigger one. `sound` needs Claude Code v2.1.329 or later in the Code tab.

```javascript
const sound = {
  ambience: {
    layers: [{ wave: 'brown', drone: true, gain: 0.2 }],
  },
}
```